**Prompt review: four Claude Tag messages from a marketing team**

A marketing lead reviewed four Slack messages that teammates wrote to Claude Tag and suggested a sharper version of each.

**1. Draft:** `@Claude what's our sponsorship policy?`
The question doesn't ask where the answer comes from. Requesting the doc makes the reply checkable, because you can open what Claude read.

```text
@Claude a vendor asked us to sponsor their conference. What's our sponsorship policy, and which doc says so?
```

**2. Draft:** `@Claude catch me up.`
A recap of a busy campaign channel should be bounded by a time window, so that it comes back in a shape you can check.

```text
@Claude catch me up on this channel since Monday: what got decided, what's still open, and anything waiting on marketing.
```

**3. Draft:** `@Claude write an announcement.`
Post the request in the thread that settled the message, and state the format, the length and the source to match. Decision docs and status memos come from the same shape.

```text
@Claude turn this thread into an announcement draft I can send to the customer list. Keep it under 200 words and match the messaging doc linked above.
```

**4. Draft:** `@Claude how are the webinar leads doing?`
Claude can check lead state against CRM records in HubSpot or Salesforce, so ask for specific records. Including the waiting time tells you which lead to chase first.

```text
@Claude which leads from last month's webinar campaign still have no owner, and how long has each been waiting?
```

A similar request can list leads that stalled before reaching a queue, with the stage where each stopped.